# Code review: preparing a Claude plugin for its next release

This review covers a change to `expense-reports`, an already released Claude plugin (a folder of skills, commands, and an MCP connector that people install together). The author wants to relabel it and submit it to Anthropic's directory.

**1. The rename edits the wrong field.**

```diff
-  "name": "expense-reports",
+  "name": "expenses-pro",
```

In `plugin.json`, `name` is the plugin's permanent identity. People install the plugin and refer to it by that value, so it must not change after release. Revert this line and put the new label in `displayName`:

```json
"name": "expense-reports",
"displayName": "Expenses Pro"
```

**2. `.mcp.json` was moved into `.claude-plugin/`.** That folder holds only the manifest. Keep `plugin.json` at `.claude-plugin/plugin.json`, the one location Anthropic's directory accepts, and move `.mcp.json` back to the plugin root next to `skills/` and `commands/`.

**3. An API key was added to `.mcp.json`.** Remove it. Everyone who installs the plugin receives its files, so no key or other secret belongs there. The file needs to reference the remote MCP server by URL:

```json
{
  "mcpServers": {
    "expenses": {
      "type": "http",
      "url": "https://mcp.example.com/mcp"
    }
  }
}
```

**4. There is no license.** Testing did not reveal this, because a plugin loads without one. The directory, however, won't list a plugin until it has a license, and validation blocks a submission that has neither a `LICENSE` file nor a `license` field. Either fix is enough: add a `LICENSE` file to the plugin folder, or set a value such as `"license": "MIT"` in `plugin.json`.